An operations engineer, Hannah, gets inventory data from Claude as JSON. The data is fine, but a closing remark sometimes trails the final brace, and she has been trimming it from saved files afterward.

The technique for this end of the reply is a stop sequence. The Claude Cookbook recipe "Prompting Claude for JSON mode" (March 3, 2024) lists it as the way to get rid of text that comes after the JSON. It works on every Claude model, including Claude Opus 5.5, Claude Sonnet 5.5, Claude Fable 5.1 and Claude Haiku 5.5.

A preamble before the JSON is a separate problem; Hannah can handle that by string parsing or by asking for XML tags around the object. If she needs output guaranteed to match a JSON schema on a current model, structured outputs (`output_config.format`) fits instead.